**Cowork**

Cowork is the Claude product for handing over a goal on your desktop and returning later to finished work. The results range from polished documents to organized files and synthesized research. It fits a person whose way of working is to give Claude a goal, step away, and check back on what Claude has completed.